**Q: If my teammate uses our connector in Claude, can they suddenly see everything in the service, including stuff they normally can't open?**

No. With a Claude connector, which is a Model Context Protocol (MCP) server that someone has added to Claude, each person's permissions mirror their access on the external service. Your teammate reaches through Claude what they can already reach in that service. Each person who uses a connector keeps three controls:

- They authenticate each connector individually.
- Their permissions match their access on the external service.
- They can disconnect at any time.

Authenticating one connector therefore doesn't authenticate another, and a person who no longer wants the link can disconnect whenever they choose.